**File type limits for uploaded plugins under skill scanning**

Skill scanning in Claude Desktop on third-party (3P) checks uploaded plugins for malicious content in version 20.10192.0 or later. With scanning on, those versions don't save an uploaded plugin that contains any of the following:

- a file of an unknown kind that isn't UTF-8 text
- a `.zip` file inside the upload
- a `.git` folder
- a file that the scan doesn't read, if `plugin.json` names it as something that Claude Code loads, such as hooks